The general counsel of a biotech company learns that an AI system will soon be used at the firm's sites in Europe, and he needs to know what rules might attach to it there. Anthropic's Enterprise AI Transformation Guide for Life Sciences says that, for organizations operating in Europe or serving European patients, the EU AI Act classifies certain life sciences AI systems as "high-risk." The word "certain" matters: the guide does not say every system receives the label. Where the classification applies, it triggers extensive requirements, which the guide groups into five areas: risk management systems; data governance; technical documentation; human oversight; and robustness, accuracy and cybersecurity. Serving European patients is a condition in its own right, listed beside operating in Europe. His first step is to determine whether the system falls in the high-risk class, since the five requirements follow from that.